Token shape and token caching are the two things verified when testing Zoom Server-to-Server (S2S) OAuth token acquisition in this example. For shape, the token must consist of three segments separated by dots:

```javascript
expect(token).toMatch(/^[A-Za-z0-9_-]+\.[A-Za-z0-9_-]+\.[A-Za-z0-9_-]+$/);
```

For caching, reading the Redis key `zoom_s2s_token` must return a truthy value once the token function `getZoomToken()` has been called. Both checks sit in a test suite labelled `'S2S OAuth'` in "Backend Automation with Server-to-Server OAuth", a guide in the Zoom plugin for Claude.